Suppose a platform prefers its existing in-house tools for finding out whether a customer qualifies for Enterprise Frontier Safeguards (EFS). That is allowed, as long as the tools apply the rules written in the instructions for Anthropic's matching script. Running the script itself is the other option. In both cases the work happens on systems that the platform operates, and customer names and the customer list aren't sent to Anthropic by this step, which is the EFS eligibility check.